Progress updates during long agentic traces come regularly from Claude Sonnet 5, and at higher quality, so forcing them through the prompt may be unneeded. Scaffolding such as "After every 3 tool calls, summarize progress" is worth trying to remove. Should the length or contents of the updates turn out to be poorly calibrated for the use case, the prompt should describe explicitly what an update looks like and supply examples.